A browser extension summarizes product reviews, and its backend hard-codes a setting that makes Claude answer with no reasoning. It works on Claude Haiku 5.5. The maintainer now wants one code path that also runs on Claude Sonnet 5.6 and survives later model swaps.

Code that turns off thinking, through `thinking.type` `"disabled"` or `"between_tools"` on the Messages API, is not portable. It fails on any model that always thinks, and Claude Sonnet 5.6 is such a model. Even models that allow it differ: Claude Haiku 5.5 takes `disabled`, while Claude Sonnet 5.5 takes `between_tools`, each at `high` effort or lower.

Low effort is the setting that carries over, working both on models that permit thinking off and on models that always think. Drop the off value and start at `low` effort when moving to Claude Sonnet 5.6.